Farid, a data engineer at an online retailer, has a Go loop that sends product descriptions to Claude one request at a time. He wants to submit them as a group, look that group up later, and see what else has been submitted.

The beta message batch methods in Anthropic's Go SDK sit under `client.Beta.Messages.Batches`. `New` creates a batch with POST /v1/messages/batches. `Get` fetches one by ID with GET /v1/messages/batches/{message_batch_id}. Both return `*anthropic.BetaMessageBatch`. `List` calls GET /v1/messages/batches and returns `*pagination.Page[anthropic.BetaMessageBatch]`.

```go
batch, err := client.Beta.Messages.Batches.New(ctx, newParams)
batch, err = client.Beta.Messages.Batches.Get(ctx, messageBatchID, getQuery)
page, err := client.Beta.Messages.Batches.List(ctx, listParams)
```

Here `newParams` is an `anthropic.BetaMessageBatchNewParams`, `getQuery` is an `anthropic.BetaMessageBatchGetParams`, and `listParams` is an `anthropic.BetaMessageBatchListParams`.